**The `/v1/messages` refusal body in linked billing**

`/v1/messages` answers a linked billing refusal (Claude Platform OAuth, beta) with a body like this:

```json
{
  "type": "error",
  "error": {
    "type": "billing_error",
    "message": "...",
    "details": {
      "error_code": "linked_organization_spend_limit_reached"
    }
  }
}
```

The error code sits at `error.details.error_code`, and the `request-id` response header holds the request's ID. Linked billing's `401` and `503` errors are different, since they include no error code. Recognize those two by combining the HTTP status with `error.type`.